Running the full answer-quality suite takes a board-game rules referee's team most of an hour, and a new hire proposes triggering it after every commit in the current cleanup. The app uses Claude Haiku 5.5, and the cleanup removes history edits that break preserved thinking, the Claude API check that invalidates `thinking` blocks when content sent before them changes.

The migration workflow is more selective. The quality eval is re-run when two conditions hold: an eval exists, and the change is one of the behavior-affecting kinds. Order matters too. The pair diff comes first, meaning `prefix_diff.py` on the two requests where a conversation first breaks. Once that pair is clean, the replay probe runs on the same slice of conversations, and the eval runs at that stage. A fix that clears its edit but moves the eval is recorded and reverted, unless it was made for safety.